# Troubleshooting: nothing to rewind to in the Python Claude Agent SDK

File checkpointing restores files to their state at a checkpoint, and a checkpoint is identified by the UUID of the user message that started a turn. These entries cover problems with capturing that UUID and using it.

**Symptom: `checkpoint_id` stays `None` after the run.**
Check the options for `replay-user-messages`. The Claude Agent SDK requires this extra argument before it delivers user message UUIDs in the response stream. Add `extra_args={"replay-user-messages": None}` to `ClaudeAgentOptions`. TypeScript programs need `extraArgs: { "replay-user-messages": null }`.

**Symptom: "No file checkpoint found for this message".**
One cause is a UUID taken from a user message that carries a tool result, which is not a checkpoint. To restore to the start of the run, keep the first user message's UUID only:

```python
checkpoint_id = None

async with ClaudeSDKClient(options) as client:
    await client.query("Add doc comments to utils.py")
    async for message in client.receive_response():
        if isinstance(message, UserMessage) and message.uuid and not checkpoint_id:
            checkpoint_id = message.uuid
```

Other common causes are an original session that lacked `enable_file_checkpointing=True`, or one that was not properly completed before the resume.

**Symptom: the run is finished and you still want to rewind.**
Open a second client that resumes the session, using the `session_id` saved from the `ResultMessage`:

```python
async with ClaudeSDKClient(
    ClaudeAgentOptions(enable_file_checkpointing=True, resume=session_id)
) as client:
    await client.query("")  # Empty prompt opens the connection
    async for message in client.receive_response():
        await client.rewind_files(checkpoint_id)
        break
```

Confirm that the second client also enables checkpointing, that the empty query comes first, and that `rewind_files()` is awaited inside the response loop before `break`.